The Model Context Protocol (MCP) Interceptors Working Group coordinates with two related groups. With the Transports WG it works on transport-level interception points, because interceptors operate on MCP message flows whose delivery behavior depends on the transport. With the Gateways IG it works on gateway-based interceptor patterns and shared concerns around routing, policy, and observability, since gateways are a key deployment model for interceptors.